**Must an app give up streaming to get a model takeover?**

It does not have to. On the Claude API, an interface can show text piece by piece as it streams and still allow a different model to take over partway through the response. The feature responsible for that takeover is server-side fallback, and it works with streamed responses. For a demonstration of live text display alongside a change of model, Claude Platform offers the example named "Streaming a response with server-side fallback."